**Why Claude Code keeps a claude.ai login after `ant auth login`**

You might sign in with `ant auth login` and find that Claude Code continues to use your claude.ai account. That happens because the resulting `user_oauth` profile, when not named in `ANTHROPIC_PROFILE`, gives way to a claude.ai login for as long as that login works. A profile set up for Workload Identity Federation (`oidc_federation`) behaves the other way and takes priority over the login. This mode-dependent rule applies to the active profile, the one chosen by `active_config` in the Anthropic configuration directory or called `default`.